**How many CA certificates can one MCP tunnel have?**

We run several CAs and I'd like to register three of them against the same tunnel. Is there a cap?

**Answer:** Yes, and three is over it. With the Claude Admin API's Create Tunnel Certificate endpoint, `POST /v1/organizations/tunnels/{tunnel_id}/certificates`, a tunnel holds at most two non-archived certificates. The limit applies to certificates that aren't archived, which you can recognize by an `archived_at` value of `null` on the certificate object.

Bundling CAs into one request isn't a way around it, because `ca_certificate_pem` must contain exactly one certificate. The endpoint is in beta and deprecated: it will be removed after a migration window, and `/v1/tunnels` on the Claude API supersedes it.